An engineer inherits the Terraform folder behind a travel booking assistant's Amazon S3 bucket. The connection to Claude passed its test earlier, and the IAM roles have names like `anthropic-efs-ingest`. She sees that the Claude Console now hands out a file that creates seven roles, and she plans to drop it into the folder as an upgrade.

That plan would break the connection. The bucket is customer-owned storage for Enterprise Frontier Safeguards (beta), holding the workspace's Sealed Safety Data, and Anthropic reaches it through those roles. Applying a seven-role file in that setup's Terraform folder deletes the fixed-name roles and cuts off Anthropic's access.

When a setup has passed **Test setup**, the check in the **Connect storage** dialog, and its roles have fixed names, the right move is to leave the setup and its storage destination as they are.